Anthropic holds the role of data processor for Claude Models on Google Cloud (Anthropic managed), the offering in which Anthropic runs the Claude API and customers reach it through their Google Cloud project. Data retention on this offering follows the Claude API's policy, and any model-specific requirements in that policy apply here too. Processing doesn't happen entirely inside Google Cloud: some supporting services, Anthropic's trust and safety systems for example, handle data outside it.